Where should the model credential live? A developer hosting a crossword-clue editing agent on her own cluster has a Claude API key and considered pasting it into the Helm values.

Self-hosted Claude Managed Agents on Kubernetes keeps it in a Secret. The server makes its model calls with the key stored as `ANTHROPIC_API_KEY` in `cma-server-upstream`, in the `cma-server` namespace. During the install, the key waits in a file named `secrets.env`, created with the placeholder `UPSTREAM_KEY=sk-ant-...` and locked with `chmod 600`. She opens the file in an editor, swaps in the real key, and then runs:

```bash
source secrets.env
kubectl -n cma-server create secret generic cma-server-upstream --from-env-file=/dev/stdin <<EOF
ANTHROPIC_API_KEY=$UPSTREAM_KEY
EOF
```

After the server's Secrets exist, she deletes `secrets.env`. A team that prefers a different inference provider can use one instead of a Claude API key.